**A conversation about four files and the Claude API**

Two engineers were sorting inputs for a research assistant built on Claude's Messages API.

"First is a white paper on a public website," Ines said.

"Hosted online, so we reference it by URL in the `document` content block," Tom answered. "One catch: an organization admin can turn off PDFs by URL in the Claude Console. If ours has, we'll see the error code `organization_media_urls_disabled`, and we'd send it as base64 data or by `file_id` instead."

"Second, a short contract on my laptop. It has no URL."

"Encode it as base64 and put the data in the request itself."

"Third is the product manual. It's big, and we'll query it every day."

"Either reason points to the Files API. We upload it, get a `file_id`, and reference that. The request payloads stay small."

Ines checked her notes. "One customer runs us on Microsoft Foundry."

"PDF support is stable there. For `file_id` sources, though, the deployment has to be Hosted on Anthropic, so we should ask which kind they have."

"Last one isn't a PDF. It's an .xlsx price list."

"Document blocks don't support binary formats like .xlsx or .docx. We convert it to text or PDF first."

"And if I export it as .csv?"

"Then it's plain text, the same as .txt or .md. Upload it to the Files API with MIME type `text/plain` and use its `file_id` in the document block."